`disableCommandPluginSources`, when unset in Claude Code managed settings (v2.1.229 or later), follows `allowManagedHooksOnly`, the managed setting that runs only the hooks an organization deploys. An organization that restricts hook execution to managed settings therefore also gets the `command` plugin source disabled, the source that installs a plugin by running a marketplace-declared command on the user's machine. The Agent SDK case differs: an application that passes `disableAllHooks: true` in the SDK's `managedSettings` option doesn't by itself disable command sources.